For non-technical people who are meant to progress into more technical work, the usual suggestion is to begin with chat and move up to Claude Code later, on the grounds that it is too complicated to use right away. One consultant who disagrees is Ussama Baggili, a partner at PwC. He told Anthropic that he finds the chat-first idea limited, and that he considers Claude Code the more optimal and natural place to start.